Compliance expertise, partnerships and intelligent automation are the areas to which differentiating value in spend management will move as AI advances, leaving software features behind as the thing that sets providers apart. This forecast is Brex's own belief, as reported in the customer case study that Anthropic published on Brex's use of Claude in Amazon Bedrock. Brex's work with Anthropic and AWS fits that belief, according to the case study.